**All I have is a spreadsheet with contract names and counterparties, no clause language. I assume the integration-management skill won't accept it without the assignment text?**

It will accept it. The `--contracts` mode of the integration-management skill, part of the corporate-legal plugin in Anthropic's claude-for-legal repository, needs only two columns in an uploaded list: Contract Name and Counterparty. Contract Type, Annual Value and Assignment Clause text help but are optional.

The upload can be the Material Contracts schedule from the purchase agreement's disclosure schedules, a CSV or Excel export from the target's contract management system, or a list prepared by hand. Where a row carries no assignment clause text, the skill directs Claude to set `assignment_mechanism` to `"not_reviewed"` and flag that contract for follow-up.